**`defer_loading`**

`defer_loading` is an optional boolean on a custom tool (`BetaTool`) in the Claude beta Messages API. When it is `true`, the tool is not included in the initial system prompt. The tool is loaded only when tool search returns it via a `tool_reference`, a block whose `tool_name` is 1 to 256 characters long.

```json
{
  "name": "lookup_order",
  "input_schema": {"type": "object"},
  "defer_loading": true
}
```

```json
{"type": "tool_reference", "tool_name": "lookup_order"}
```